**Q: A friend mentioned that the Questrade connection for Claude has tools related to orders. What are they actually called?**

On its Claude marketplace listing, the Questrade MCP server has three tools with "instruction" in their names: `create_order_instruction`, `create_option_instruction` and `get_instruction`. Two begin with `create_`, one named for orders and one for options, and the third begins with `get_`. A separate tool, `get_order_history`, also mentions orders but belongs with the account and portfolio tools. The server is what gives Claude a natural-language interface to a Questrade brokerage account. When the listing describes trading, its wording is that users can "explore trades" and "discuss potential trades" through conversation.